A key or bucket whose setting was just replaced, removed, or turned off may not show up as retired yet, because the move happens only once Enterprise Frontier Safeguards (EFS, in beta on Google Cloud's Agent Platform) has stopped using it for new data. It must keep working in Google Cloud in the meantime. After the move, retrieving the project's data controls on the Claude API (beta) shows it under `retired_keys` or `retired_buckets`, and the customer keeps it until the time given in `expires_at`.